**Reference: Claude for M365 data by destination**

Claude for M365 is the Claude add-in for Office apps. This list groups part of its outbound data by recipient.

**The configured model endpoint** receives conversation text, attachments, and the document content Claude is asked to work with. For a third-party platform deployment, this is the organization's own Vertex AI, Bedrock, Azure, or gateway endpoint. The contents of chat history and skills go here whenever Claude uses them.

**Anthropic, as uploaded files (Claude account sign-in).** Unless code execution is off, attaching a file uploads it under the user's Claude sign-in, ahead of sending the message. Expiry comes 28 days after upload. Where Anthropic does not accept an expiry for the organization, the file has none, and the add-in performs no deletion of its own.

**Anthropic's transcription service (Claude account sign-in).** Dictated audio streams there by way of Anthropic's server at `pivot.claude.ai` during dictation, and the text returns by that path.

**Microsoft's icon service (Claude account sign-in, PowerPoint).** Claude's icon search words arrive through `pivot.claude.ai`, with no account or email address included. The add-in requests one noun, such as "chart", but does not restrict the result, so the words can reflect the presentation or the conversation.

**The user's Claude account** holds any skill saved with **Save to claude.ai**, in place of the on-device `claude-local-skills` store. The option appears only when the add-in connects to claude.ai with a Claude account.

**No backup or sync destination** exists for chat history, other uploaded skills, or connector registrations. A second device does not receive them, and no server keeps a backup.